**Freeing context space in a long Claude Code session**

To make room in the context window partway through a long Claude Code session, you can swap the message history for a summary of it. Claude then continues from the summary, and the earlier messages are deleted. This is compaction, run with the `/compact` command. Since the summary takes the place of those messages, any important detail it drops can cause Claude to wander from the intended direction.